**Questions from an AWS admin about linking an account to Anthropic**

*A colleague sent me commands from the Verification Portal. What is this for?*
Your colleague is linking the AWS account to your company's Anthropic organization. They work in Anthropic's Verification Portal at portal.anthropic.com, and your part is a short setup in AWS.

*Why does it have to be me?*
Linking needs an admin of the cloud account, which on AWS means an account admin. The counterparts elsewhere are a project owner on Google Cloud, and a directory admin and subscription owner on Azure.

*Where did the commands come from?*
When the person in the portal isn't the cloud admin, they forward the setup commands. For AWS, clicking **Or use the AWS CLI** reveals them. Azure handoffs involve more: the directory (tenant) ID is sent too, someone with a Microsoft Entra role such as Cloud Application Administrator runs the first command, and a subscription owner runs the second.

*What does Anthropic get in our AWS account?*
It gets a role named `AnthropicVerification`. The role has a single permission, which is to read its own definition.

*Can we unlink later?*
You can't unlink the account yourselves. That request goes to your Anthropic account team or Anthropic support.

*We want Enterprise Frontier Safeguards or zero data retention on Amazon Bedrock. Is this the right procedure?*
No. For either one on Amazon Bedrock, start the link from AWS and skip the standard portal steps. If zero data retention is meant for your company's own use, your account team explains how to start.